Writing instructions for a research agent, Lucas wants to tell it where on disk its saved notes will be, and he wonders what decides the folder.

The answer is the memory store's `name`. In the Anthropic Terraform provider (public beta), the `anthropic_beta_memory_stores` data source lists memory stores, and each object in `items` has a `name`: a human-readable String of 1–255 characters. The store's mount path sits under `/mnt/memory/`, and the slug in that path is derived from the name.

```hcl
data "anthropic_beta_memory_stores" "all" {}

output "names" {
  value = [for s in data.anthropic_beta_memory_stores.all.items : s.name]
}
```

So the name does two jobs for Lucas. It labels the store for people reading the list, and it is the origin of the slug under `/mnt/memory/`. The separate `id`, of the form `memstore_...`, is what attaches the store to a session.